**Q: Our plugins are in a public repo on github.com. Can I point our Claude organization's marketplace at it?**

Not while it's public. For a GitHub-synced marketplace on a Claude Team or Enterprise plan, a repository on github.com must be private or internal, because public repos aren't allowed for organization marketplaces. You can also connect a repository hosted on your organization's GitHub Enterprise host.

After you connect an eligible repository, you manage plugins as code there. When you push changes, a sync updates the marketplace, and that sync can be triggered either manually or automatically.